**Sequential Thinking (MCP reference server)**

Sequential Thinking is a current official reference server for the Model Context Protocol (MCP). It supports problem-solving that is dynamic and reflective, carried out through sequences of thoughts. Its source code is in the `modelcontextprotocol/servers` GitHub repository under `src/sequentialthinking`, a folder name written as one word with no space or hyphen.